**Q: If a subagent gets rate limited halfway through, does the parent get the error text as though it were the answer?**

No. In the Claude Agent SDK, a subagent is a separate agent instance that the main agent delegates a subtask to, and it normally ends by returning a final report to that parent. When an API error ends the subagent early, the error is never delivered as the subagent's result. A rate limit is one example of such an error. So if a `code-reviewer` subagent is cut off by a rate limit partway through a review, the rate-limit error won't be handed to the parent as the review's outcome.